"What's my name?" sent alone to the Claude API gives the model nothing to work from, even if the name was mentioned in the previous request. The question has to arrive together with the turn where the user introduced themselves and the assistant's answer to it. This follows from the API being stateless; only a message thread removes the need to resend the full history. In TypeScript, the history goes in `messages`:

```typescript
const messages: Anthropic.MessageParam[] = [
  { role: "user", content: "My name is Priya." },
  { role: "assistant", content: "Hi Priya!" },
  { role: "user", content: "What's my name?" },
];
await client.messages.create({ model: "claude-opus-5-6", max_tokens: 16000, messages });
```